**How OG Ads Manager handles changes**

OG Ads Manager, a Claude marketplace plugin for reporting on and managing ad platforms, puts a confirmation step in front of changes. Its listing states: "Every change to an ad account, a website or public content returns a preview first and applies only after you confirm." Three kinds of action are exempt, according to the listing: connection links, support reports and data reads run without a preview.